An administration script has been calling Claude Platform's Admin API without trouble after an interactive `ant` CLI login, and then HTTP 401 begins to come back. Try the second command below alone first, because it fetches a replacement when the previous token has expired. Should that not help, repeat your original login command (shown here in its `--admin` form) followed by the export.

```bash
ant auth login --profile admin --admin
export ANTHROPIC_AUTH_TOKEN=$(ant auth print-credentials \
  --profile admin --access-token)
```

These steps address a short-lived value that is never refreshed where it is stored: the token in `ANTHROPIC_AUTH_TOKEN`.